The hosting budget for a ski-trip planner has no line for browsers. Its founder wants Claude to visit resort sites, read lift-ticket options, and pick dates, and he assumed the pages would load somewhere on Anthropic's servers.

Claude's browser use tool covers the navigating, reading, and interacting he has in mind, but the budget needs correcting. The tool is an Anthropic-defined client toolset: Anthropic defines the tools that Claude can call, and the developer's application carries them out. The planner runs the browser, receives each call from the Messages API, performs it with its own browser automation, and sends back the result. None of those actions runs on Anthropic's side.

In practice he adds `{"type": "browser_toolset_20260801"}` to `tools`, then provisions a browser along with the code that drives it.